Attributing a request to a user profile was introduced in ClaudeForFoundationModels, Anthropic's project at anthropics/ClaudeForFoundationModels, on 2026-09-09. The version that added this capability was 0.2.0. A team moving to that version from 0.1.4 for user profile attribution also takes on its breaking change: the adoption of Xcode 27 beta 5 and the replay of assistant turns (Claude's earlier replies) as the API sent them.